Terraform prints warnings about `-target`, and the engineer at a brewery inventory tool stops typing. He is trying to strip Anthropic's permissions from an Amazon S3 bucket without destroying the bucket's contents.

Those warnings are expected. The bucket was customer-owned storage for Enterprise Frontier Safeguards (EFS), a Claude Platform beta, and the header of its Terraform file contains a removal command that takes out only the roles and their policies, so the data is kept. He runs it in the folder that holds that file, passing the same region and values that he used at setup.

Before typing `yes`, he reads the plan and confirms that each listed resource is either an `aws_iam_role` or an `aws_iam_role_policy`. Any later apply creates the roles again. The removal belongs at the very end, once the storage destination's delete finishes or the Anthropic account team tells him to go ahead.